When orders load but payout reads fail, the forecast still needs to know how long money takes to arrive. Guessing that settlement lag from order dates, or borrowing another store's norm, is ruled out. Claude is instead to ask the owner whether payouts are daily or weekly and what the lag is in days, build on that answer, and credit the owner for the timing in the Sources line. Anthropic's cash-flow-snapshot skill, in the small-business plugin, traces the failure to the Shopify connector, whose scopes leave out Shopify Payments.